**Q: What did the Rivet guidance in the Zoom plugin for Claude get checked against? Is it just someone's notes?**

The guidance was checked against real Zoom code. The Rivet SDK skill in the partner-built Zoom plugin for Claude, which lives in the GitHub repository anthropics/knowledge-work-plugins, lists four Zoom repositories as its validated sources:

- `zoom/rivet-javascript-sample`
- `zoom/isv-rivet-starter`
- `zoom/Rivet-Server-Sample`
- `zoom/rivet-javascript`

The skill records the results in `skills/rivet-sdk/references/samples-validation.md`, a file titled "Rivet Sample Validation and Observed Drift". That file sets out the lifecycle and architecture patterns these four repositories confirmed, the additions the skill took from them, the contradictions it noticed, and its recommendations.